To know which conditions, consents, documents and filings still stand in the way of closing a deal, a Claude for Legal user calls the Closing Checklist Driver. After close, a phased integration plan with consent tracking and weekly status comes from the Integration Runbook. Their commands, in order:

```
/corporate-legal:closing-checklist
/corporate-legal:integration-management
```

Watching the virtual data room (VDR) for new uploads and posting the closing checklist status is left to a scheduled agent, Data Room Watcher. All three ship in Anthropic's `corporate-legal` plugin, and lawyers review what they draft.